A request to list chats through the Compliance API fails when it is made with a Console Admin API key. The message reads:

```text
Missing required scopes. Got: ['api:admin', 'read:compliance_activities'] Needed one of: ['read:compliance_user_data', 'read:org_audit']
```

Other content and directory endpoints, files among them, reject that key type too, each naming the scope that its endpoint family needs. The fix is a Compliance Access Key created in claude.ai, the only key able to carry the required scope. The rejection arrives as a 403 with type `permission_error`.